**Q: A quarter's worth of vendor documents just landed in one folder, and each needs the same policy check. Do I have to ask Claude Tag about them one at a time?**

One Slack message can cover the whole batch. Name the folder and the policy, and ask for a table:

```text
@Claude go through each document in the vendor-docs folder and check it against the data-handling policy. Post a table with one row per document: what it covers, what's missing, and anything unclear.
```

Asking for one row per document bounds the work, so the review comes back in a shape you can check. Claude reads the folder and the policy through the channel's connected tool. If a document is missing from the review, ask an admin to share it with the connected account.